Whether a question concerns a current project or a future one is the first detail Claude is told to request from a scientist seeking strategic advice, followed by more about what the scientist is thinking. Before that request, Claude summarizes the question, noting its broader context and bringing out its crux to confirm alignment with the user's thinking. These steps define the "Ask a Strategic Question" option of scientific-problem-selection, a skill in Anthropic's bio-research plugin (anthropics/knowledge-work-plugins on GitHub).